Existing `thinking` and `redacted_thinking` blocks matter when `system` or `tools` change for a message thread (beta, Claude Messages API). The change requires a new create request with the full conversation. On Claude Fable 5.2, Claude Fable 5.1, Claude Mythos 5.2, Claude Mythos 5.1, Claude Opus 5.6, Claude Opus 5.5, Claude Sonnet 5.6, Claude Sonnet 5.5 and Claude Haiku 5.5, it also invalidates those blocks, and the request can return a 400. Leaving every such block out of the conversation avoids the error. The model then answers without that earlier reasoning.